**My manager wants evidence that the repair to our customer-owned storage bucket worked. What counts as confirmation on Anthropic's side?**

The evidence is `status.healthy` reading `true` when you get the bucket through the Claude Admin API (`GET /v1/organizations/external_storage/{external_storage_id}`, beta header `anthropic-beta: efs-2026-10-01`). Expect a wait: the field usually stays `false` until Anthropic's next check passes, and that check runs once a day.

Don't promise your manager an `external_storage.recovered` webhook as the proof. That event, part of the organization webhooks beta, might not arrive.

One task remains after you see `true`: tell your Anthropic account team that the bucket works again. They can then confirm whether Anthropic needs to recover data from the time it was failing.